**When a user closes an MCP elicitation prompt without answering, my client reports `"decline"`. That's the same as cancelling, isn't it?**

They are different outcomes. An elicitation is a server's `elicitation/create` request for information from the user, and the client answers with an `ElicitResult`. In the Model Context Protocol (MCP) 2026-07-28 schema, the required `action` field of that result takes one of three values:

- `"accept"`: the user submitted the form or confirmed the action.
- `"decline"`: the user explicitly declined the action.
- `"cancel"`: the user dismissed it without making an explicit choice.

Closing the prompt with no decision matches the third value, so your client should return `{"action": "cancel"}`. Reserve `"decline"` for a user who explicitly refuses.